Regulated firms need certain controls, according to Anthropic, and it names them as "advisor approval on every action, audit trails, and no training on your clients' data." The word "your" addresses the advisory firm. The list describes the controls in the Anthropic offering that connects Claude to an advisory firm's existing tools, Claude for Financial Advisors.